Look for other uses before you revoke a key that ended up in the connect token's place on an MCP tunnel in Claude Enterprise. A setup token or other key stored there remains valid, and revoking it disconnects whatever else depends on it; once you've checked, revoke it. For the tunnel client itself, view the token's status on the tunnel's page and replace the connect token. These steps answer `HTTP 401 Unauthorized` in the tunnel client's log.